A smart greenhouse dashboard lets growers ask Claude for the outdoor conditions. The developer lists the two allowed temperature scales in a sentence of prose, and he has marked every input as mandatory even though most growers never pick a scale. Claude API tool definitions have better places for both decisions inside `input_schema`, the JSON Schema for a tool's inputs.

A parameter with a fixed set of values should use `enum`. The `required` array should hold only the parameters that are truly required, and the others should be optional with defaults.

```json
{
  "type": "object",
  "properties": {
    "location": {"type": "string", "description": "City and state, e.g., San Francisco, CA"},
    "unit": {
      "type": "string",
      "enum": ["celsius", "fahrenheit"],
      "description": "Temperature unit"
    }
  },
  "required": ["location"]
}
```

A weather lookup cannot run without a place, so `location` stays required. The `unit` is optional and should have a default.